A video element in a Zoom Windows Meeting SDK Custom UI app can have one of three data types: video, avatar or screen name. When that type changes, the SDK calls `onRenderDataTypeChanged` on the app's `ICustomizedVideoContainerEvent` listener and passes a `dataType` argument, which is `VideoRenderData_Video`, `VideoRenderData_Avatar` or `VideoRenderData_ScreenName`. In the Zoom plugin's Virtual Method Implementation Guide, these three identifiers are given as the values of `VideoRenderDataType`.